**Q: Having Claude draft a plugin agent for me using plugin-dev's template: what's the workflow, start to finish?**

The AI-Assisted Agent Generation Template, part of the plugin-dev plugin in the anthropics/claude-plugins-official repository, lays out four steps for producing a Claude Code plugin agent.

1. Describe the agent need, including its task, its triggers and its responsibilities.
2. Send the generation prompt to Claude, with your description filled in and the agent-creation-system-prompt loaded.
3. Receive a JSON configuration from Claude.
4. Convert that JSON into an agent file at `agents/[identifier].md`, where `identifier` is the agent name given in the JSON.

In the template's first worked example, Claude generates the JSON and you create the Markdown file from it.